**Who created the CA, and which host lost its directory?**

Two details settle how certificates return after `data/` is lost with no current backup on a Docker Compose MCP tunnel in Claude Enterprise. On the first host, a certificate authority (CA) you supplied is copied, whereas one created by setup means running setup with a new token. An added host gets its certificate as a copy from the first host. Your own server certificate is the exception, since any host copies it in. The rebuild step is titled "Put the certificates back".